**Update Service Account Workspace Member (Claude API)**

Update Service Account Workspace Member is the Claude API endpoint that changes the role a service account holds in a workspace. It uses the POST method, and both the workspace and the service account are identified in the URL:

```
POST /v1/organizations/workspaces/{workspace_id}/service_accounts/{service_account_id}
```

The request body carries the new role in `workspace_role`. Callers authenticate with an OAuth access token that has the `org:admin` scope, since Admin API keys are not accepted here. The endpoint works only on explicit workspace memberships.